Four Claude Sonnet models are listed as Active, Anthropic's term for fully supported and recommended. On Anthropic-operated platforms such as the Claude API, `claude-sonnet-5-6` has a tentative retirement date of not sooner than December 21, 2027. The equivalent date is September 28, 2027 for `claude-sonnet-5-5`, June 30, 2027 for `claude-sonnet-5`, and February 17, 2027 for `claude-sonnet-4-6`.